**New Look** is a setting in the Claude Code extension for VS Code that affects how the chat panel is designed. As of v2.1.339, first-time installs in desktop VS Code have a default design for the panel. When your chat panel looks different from that default, turning on **New Look** gives you that design.